A library's hold-request assistant reuses schemas copied from another system, where an empty value is flagged like this:

```json
{ "type": "string", "nullable": true }
```

Requests to Claude Opus 5.6 come back with a 400 error. With strict tool use (tools marked `strict: true`) or structured outputs, most keywords outside JSON Schema are rejected on this model and must be removed. `nullable` has a direct substitute, an `anyOf` holding the original schema plus the null type:

```json
{ "anyOf": [{ "type": "string" }, { "type": "null" }] }
```

Timing deserves care. Conversations on Claude Opus 5.6 need to be append-only: when a thinking block is sent back, the API checks that the `system` prompt, `tools` and messages before it are unchanged, and by default a mismatch returns a 400 error. Altering a tool's schema counts as such an edit, so the corrected schema is best introduced in new conversations where possible.